# Design note: permission rules for web access, files, skills, and artifacts in Claude Code

This note records how our team writes Claude Code permission rules, which take the form `ToolName(specifier)`.

**Web.** `WebFetch` fetches content from a specified URL, and its rules match on a domain. `WebSearch` performs web searches and takes no specifier, so we can only allow or deny it as a whole.

**Files.** `Write` creates or overwrites files. Path rules for it use the `Edit(...)` format, which applies to Edit, Write, and NotebookEdit.

Our allow entries:

```
WebFetch(domain:example.com)
WebSearch
Edit(/src/**)
Skill(deploy *)
```

**Skills.** A skill is a reusable prompt-based workflow. It adds no tool entry of its own, because the `Skill` tool executes it, and the last rule above matches on skill name. Team members should know that `Skill` can ask for approval before it runs a skill that sets `allowed-tools`, `disallowed-tools`, or `hooks`. It can also ask before running a skill that comes from an MCP server.

**Artifacts.** An artifact is a private, interactive HTML page on claude.ai. Claude can work with artifacts through the `Artifact` tool or through the `mcp__claude-artifacts__*` tools, which publish, update, and read them. We want a prompt before either route, so we added one ask rule:

```
Artifact
```

A bare `Artifact` ask or deny rule, written without parentheses, continues to apply when Claude calls the `mcp__claude-artifacts__*` tools in place of `Artifact`.